Two questions sit on the desk of Ingrid, a credit officer at a regional lender. The valuation report for a medical office building runs long, and she wants its key points and confirmation that the math holds. She also wants to know whether the anchor tenant's final lease still reflects the terms sketched out during negotiation.

CREparser Deal Review, a connector that can be added to Claude, addresses both, according to its Claude marketplace listing. It abstracts appraisals, drawing out their main contents, and tests their valuation arithmetic. Separately, it compares a letter of intent or term sheet with the signed lease. Ingrid would supply the appraisal for the first question. For the second she needs both sides of the comparison: the earlier letter of intent or term sheet, and the lease as signed.